A recipe app shows only the first sentence of each answer from Claude. The developer passes cookbook excerpts to `claude-opus-5-6` as `search_result` blocks (text labeled with a source and title, citations enabled) and displays just the first item of the response's `content`.

Nothing was cut off. In the Claude Messages API, an answer that cites search results can arrive as several `text` blocks. Those drawing on a search result have a `citations` array, while linking phrases between them can come with none. An uncited connecting block looks like this:

```json
{
  "type": "text",
  "text": "\n\nTo set this up from scratch, you'll need to "
}
```

The fix is to walk through all of `content` in order, display every block's `text`, and add a footnote only where citations are present. A single sentence may begin in an uncited block and finish in a cited one, so the renderer should join the blocks as running prose.